QuickBooks Payroll is read by the month-end-prep skill in Anthropic's Small Business plugin through one tool:

```
qbo_payroll_get_company_last_payroll_run
```

It returns the most recent payroll run with its totals. Runs from earlier in the month are in the payroll summary export. The skill says to confirm the field names before the first close.